The constrained-executor exception is one documented case in which a multi-model topology merits a preflight during an eval-driven Claude cost search. The executor is the model that carries out the task, and the exception applies when it is required to be cheap or non-Claude. Under that constraint, one specific shape can pay: the strong model makes a single plan call up front and has zero interaction with the executor mid-run.